**Q:** New to the Zoom Video SDK here. When someone's screen share changes state, what does the callback give me, and what do I do first?

**A:** The callback is `onUserShareStatusChanged`, and it receives three parameters: the share helper `IZoomVideoSDKShareHelper* pShareHelper`, the user `IZoomVideoSDKUser* pUser`, and the share action `IZoomVideoSDKShareAction* pShareAction`, which represents the specific share stream. The Windows example in the Zoom plugin of Anthropic's knowledge-work-plugins repository returns early if `pShareAction` is null. It then reads the state with `pShareAction->getShareStatus()`:

```cpp
void onUserShareStatusChanged(IZoomVideoSDKShareHelper* pShareHelper,
                               IZoomVideoSDKUser* pUser,
                               IZoomVideoSDKShareAction* pShareAction) {
    if (!pShareAction) return;
    
    ZoomVideoSDKShareStatus status = pShareAction->getShareStatus();
```

The rest of the handler branches on `status` to subscribe or unsubscribe.